**Q: I maintain a Claude Code plugin, and users say it prints a warning at startup about its `agent` setting. Did the setting stop working?**

It still works. Claude Code 2.1.323 (November 12, 2026) deprecated a plugin's `agent` setting without removing it, so the setting continues to apply. What the release added was a warning, shown in three places: at startup, in the output of `claude plugin list`, and in `claude plugin validate`. Your users are seeing the first of those, and you can see it yourself by running either command.